Waking a self-hosted sandbox setup and receiving events at an endpoint rely on the same kind of mechanism in Claude Managed Agents. A backend that wants deliveries registers its endpoint, verifies signatures with HMAC, and works within the event types that are supported and the delivery semantics that are defined. All of this goes under the name webhooks. The variant for sandboxes that the customer hosts is called webhook-driven wake.